The director of a small food bank notices two gaps after a busy month. The Monday update to volunteers went out only twice, and a supplier's pressing email sat unread for days. Nobody was careless, but both jobs relied on a person thinking of them at the right moment.

Anthropic names this problem on its page for the webinar "Scheduled tasks: hand Claude the work you repeat every week," announced with its partner Andela for Dec 22, 2026. In Anthropic's words, "Weekly updates get skipped and urgent emails get missed when they depend on someone remembering." The answer it proposes is scheduled tasks, meaning recurring work that Claude runs on a schedule. Anthropic says these tasks handle such work while the user is away, and the session promises to show attendees how, with tasks built live.